Tone, accuracy and safety were the three critical factors that decided one education company's choice of AI model for classroom use. According to Anthropic's customer case study, these factors set Claude apart for educational applications after a comparison of multiple AI models. The company that ran the comparison and selected Claude was ClassDojo.